**Most of our matter tracking lives in HighQ iSheets. Does the Claude plugin just list them, or is there more to it?**

There is more. The HighQ plugin for Claude has six iSheet tools, which make up a third of its 18 tools:

- `list_isheets`
- `list_isheets_with_configuration`
- `list_isheet_columns`
- `list_isheet_views`
- `list_isheet_audit_events`
- `search_isheet_items`

Besides the two tools that list iSheets, there are separate ones for columns, views and audit events, and `search_isheet_items` searches the items. The plugin's listing presents audit history review as something for administrators. All iSheet access through the plugin is read-only and, per the listing, follows existing HighQ permissions.